Switching models does not move an agent's built-in tools out of beta. Whether a Claude Managed Agents agent runs on `claude-opus-5-6`, `claude-sonnet-5-6` or `claude-haiku-4-5-20251001`, its shell, file, pattern-matching, text-search and web tools (`bash`, `read`, `write`, `edit`, `glob`, `grep`, `web_fetch`, `web_search`) carry beta status. Together these tools are called the agent toolset, which is a beta feature for every model. Amazon Bedrock lacks the two web tools.